A cloud engineer at a travel company runs everything on AWS and wants the Claude desktop app to reach models through Bedrock. Her team keeps named AWS profiles in a non-standard folder, and the AWS command-line tool is installed in an unusual place.

Claude Desktop on 3P (third-party) has managed-configuration keys for this, all starting with `inferenceBedrock`:

- `inferenceBedrockRegion`: AWS region
- `inferenceBedrockBaseUrl`: Bedrock base URL
- `inferenceBedrockServiceTier`: Bedrock service tier
- `inferenceBedrockBearerToken`: AWS bearer token
- `inferenceBedrockProfile`: AWS profile name
- `inferenceBedrockAwsDir`: AWS config directory
- `inferenceBedrockAwsCliPath`: AWS CLI path

The last three match her situation: the profile name, the folder and the location of the tool. Six of the seven are marked as also working with the Admin Console, while `inferenceBedrockBearerToken` carries no such badge.